# A subtitle tool whose `main` function cannot wait

Until now, a film club's subtitle-cleanup utility has been an ordinary synchronous Rust program. Its author added the `anthropic` crate to have Claude tidy the lines, pasted a call ending in `.await?` into a plain `fn main()`, and could not get it to build.

The Anthropic Rust SDK (in beta, for Rust 1.94.1 or later) is async, and its setup has a second dependency, the Tokio runtime. Tokio is added with two features switched on:

```bash
cargo add tokio --features macros,rt-multi-thread
```

The entry point then becomes an async function marked with Tokio's attribute and returning the SDK's result type:

```rust
use anthropic::Client;

#[tokio::main]
async fn main() -> anthropic::Result<()> {
    let client = Client::from_env()?;
    Ok(())
}
```

Requests to the Claude API can now be awaited inside `main`, and `?` passes the SDK's errors upward.